Handling deprecations in the Zoom Contact Center Android SDK takes two habits, according to the Android Reference Map in the partner-built Zoom plugin for Claude (anthropics/knowledge-work-plugins). One concerns app code, where the map says to "Keep runtime guards for enum/value additions and optional callbacks." The other concerns the SDK packages themselves: for every version package, not only one, a developer should review the file named `deprecated.html`.